The process that submits a Claude API Message Batch may not be the one that collects its results, given that a batch can run for as long as 24 hours. One value connects the two stages. In the Claude Ruby SDK it is `batch.id`, available on the object that `client.messages.batches.create` returns, and it should be saved at submission time.

```ruby
batch = client.messages.batches.create(requests: requests)
puts "Created #{batch.id}"
```

With the stored ID, later code can check status through `retrieve`, read output through `results_streaming`, or stop the batch through `cancel`.